**Enterprise Admin API key: conditions for Claude Tag access**

The Enterprise Admin API key is the credential for the Claude Tag API, a beta available to Claude Enterprise organizations only. The organization's primary owner creates it in claude.ai, on the API settings page at **Organization settings > API** (https://claude.ai/admin-settings/api-access). It has to belong to the Claude Enterprise organization as a whole, and it needs `read:claude_tag`, `write:claude_tag` or both. Keys that come from the Claude Console don't work with this API.